An interface that shows thinking from Claude Sonnet 5.5 can find nothing to display on certain responses. This happens when a safety classifier refused a request whose thinking type was `between_tools` and Claude Sonnet 5 answered in its place. For that attempt the Claude API applies `thinking: {"type": "disabled"}`, so no thinking text comes back. The handoff is performed by server-side fallback, a beta requested with `fallbacks`.